**Prompt caching rates on Claude Opus 4.7 and how read prices vary by model**

Prompt caching has its own prices for writing content to the cache and for reading it back, all quoted per million tokens (MTok). The reference point is a model's base input price. For Claude Opus 4.7 that base is $5 / MTok, with output billed at $25 / MTok. Requests sent through the Batch API receive 50% off input and output.

Claude Opus 4.7 has three caching rates. A 5-minute cache write is $6.25 / MTok, a 1-hour cache write is $10 / MTok, and a cache read is $0.50 / MTok. Both writes cost more than ordinary input, and a read costs a tenth of it. Consider 400K tokens of reference text that are written once and read nine times. The nine reads total $1.80. Adding a 5-minute write ($2.50) gives $4.30, and adding a 1-hour write ($4.00) gives $5.80. Sending the same text ten times as ordinary input costs $20.

The one-tenth ratio does not hold for every Claude model. Cache reads fall into three groups:

| Read price as share of base input | Models |
| :--- | :--- |
| 2.5% | Claude Fable 5.2, Claude Mythos 5.2, Claude Fable 5.1, Claude Mythos 5.1 |
| 5% | Claude Opus 5.6, Claude Opus 5.5, Claude Sonnet 5.6, Claude Sonnet 5.5 |
| 10% | The general rate, which Claude Opus 4.7 follows |

This can reverse a price ranking. Claude Fable 5.2 lists at $8 input and $40 output per MTok, above Claude Opus 4.7 on both. Its cache read is 2.5% of $8, or $0.20 / MTok, which is below the $0.50 that Claude Opus 4.7 charges.